To describe a Claude eval hill-climb accurately after, say, four rounds of changes, the model needs four rationales and four sets of results, since the account has to cover each harness change and what it did. In the `/claude-api hillclimb` layout, a round's rationale lives in `vN/change.md` and its aggregate scores live in `vN/summary.json`, where `vN/` is that round's directory. The model reads every one of them before writing, and the short paragraph that results goes into `narrative.md`.